Is a Zoom REST API failure caused by the developer's code or by the API? Testing the call in Postman is the recommended way to separate the two. Zoom's own status is a separate question, answered by visiting status.zoom.us. These two recommendations close the seven-step troubleshooting checklist in the REST API common-errors reference of the partner-built Zoom plugin, found in the repository anthropics/knowledge-work-plugins.